**Our authorization server rejects `offline_access` as an unknown scope. How do I stop Claude Desktop on 3P from requesting it in access-token mode?**

Set `appendOfflineAccess` to false in the `inferenceIdpOidc` object, the OpenID Connect identity provider key available since version 2.7032.0. This boolean defaults to true. In access-token mode, meaning `bearerTokenType` is `access_token`, it makes the app add `offline_access` to the scopes so that the identity provider returns a refresh token for silent refresh.

Your situation is the only one in which it should be turned off: an authorization server that rejects `offline_access` as unknown. After disabling it, add that server's own refresh-token scope to the `scopes` attribute.